**I upload with `$client->files->upload()`, so I expected to list a Managed Agents session's files with `$client->files` and a `sessionID:` argument. Is that the shape?**

It differs on both counts. Listing a session's files in the Claude PHP SDK goes through the beta files client, `$client->beta->files`, and the session ID travels in an argument named `scopeID:`. The call also passes the Managed Agents beta through `betas:`.

```php
$files = $client->beta->files->list(
    scopeID: 'sesn_abc123',
    betas: ['managed-agents-2026-04-01'],
);
```

Replace `'sesn_abc123'` with your own session's ID. The files arrive in the `->data` array of the result, which makes `$files->data[0]` the first one and `$files->data[0]->id` its ID.